Where does AWS enter the client setup? That is what a Java developer asks while wiring a brewery's tasting-note writer to Claude Opus 4.6 on Amazon Bedrock's `bedrock-runtime` endpoint.

In the Anthropic Java SDK, a backend points the client at Bedrock: `BedrockBackend.fromEnv()` goes into `.backend(...)` on the client builder. The request then uses `client.messages().create(params)` with a Bedrock model ID, and the reply text comes from streaming over the content blocks.

```java
import com.anthropic.client.AnthropicClient;
import com.anthropic.client.okhttp.AnthropicOkHttpClient;
import com.anthropic.bedrock.backends.BedrockBackend;
import com.anthropic.models.messages.MessageCreateParams;
import com.anthropic.models.messages.Message;

void main() {
    AnthropicClient client = AnthropicOkHttpClient.builder()
        .backend(BedrockBackend.fromEnv())
        .build();

    MessageCreateParams params = MessageCreateParams.builder()
        .model("global.anthropic.claude-opus-4-6-v1")
        .maxTokens(1024L)
        .addUserMessage("Write a tasting note for a smoked porter.")
        .build();

    Message response = client.messages().create(params);
    response.content().stream()
        .flatMap(block -> block.text().stream())
        .forEach(textBlock -> IO.println(textBlock.text()));
}
```

The build should keep `anthropic-java` and `anthropic-java-bedrock` at major version 2, because Claude Opus 4.6 doesn't support API version `2026-10-21` on Bedrock.